**Q: Our team uses a niche tool that I'd love Claude to work in directly. Is that even possible, or does Anthropic have to approve it first?**

It's possible through a custom connector, which links Claude directly to your own tools and data sources over remote MCP (Model Context Protocol). You have two routes. If a remote MCP server already exists for the tool, connect Claude to it. If none exists, you can build your own remote MCP server to connect with any tool.

Custom connectors let you reach services that Anthropic hasn't verified. Once one is connected, Claude can access that service and also take action in it, so consider what the server lets Claude do before you connect it.